A developer adapting lesson tools for a district asks how three leveled handouts can keep the same questions word for word while one carries extra help.

In the social studies worksheets of Anthropic's `k12-lesson-differentiation` skill, tasks are pulled one at a time from shared content, where N is the task number:

```json
{"type": "from_shared", "key": "tN", "label": "N"}
```

A workspace block follows each one. Source-analysis task text is therefore identical on all three tiers and never re-typed. Writing space after each task is automatic, so answer boxes are not added.

Each task may have at most one scaffold block directly above it, worded "For Task N — ...". These blocks appear for the Below tier only and follow the fade in rules R4 and R7, under which support decreases across tasks. Tier-only add-ons, such as the Above "Go further" extension, get their own headed sections.